Four to seven bullets is the range Anthropic's Small Business plugin sets for listing responsibilities in a job posting. Claude is told to prioritize the duties that matter most instead of cataloguing everything, to use action verbs, and to open every bullet with something the hire will own rather than help with. These rules govern the part titled What You'll Do in the job-post-builder skill's Job Post Structure Guide.